# Walkthrough: what Claude Code does while you type one prompt

Assume that spell checking is enabled through the `spellcheck` setting and that a checker (aspell, hunspell, or ispell) is installed. You type this line into Claude Code's prompt input:

```text
Fix teh user_id bug, see https://example.com/ticket :heart:
```

**`teh`.** Nothing happens while you are still typing the word. After you move past it and pause, Claude Code underlines it if the checker's dictionary doesn't know it. Typing a misspelled word plus a space is also the way to verify that spell checking is on.

**`user_id`.** The underscore makes the word look like code, so it is skipped. Words with digits or with a capital letter after the first are skipped too, along with commands such as `/help`, `@` mentions, file paths, flags such as `--verbose`, and text in backticks. Chinese, Japanese, Korean, Thai, Lao, Khmer, and Myanmar text is also left alone.

**The URL.** Spell checking skips URLs. The `:` inside it doesn't open emoji suggestions either, because an emoji shortcode must start the input or follow a space.

**`:heart:`.** This colon follows a space, so it begins a shortcode. A colon plus at least two characters of a name, such as `:hea`, opens a suggestion popup, where `Tab` or `Enter` inserts the highlighted emoji. If you finish the name instead, the closing `:` replaces the text with ❤️ immediately.

To keep `:heart:` as literal text, set `emojiCompletionEnabled` to `false` in `settings.json`, which removes the replacement and the popup together.